In a gardening advice app, the "show reasoning" link appears under a long question about sick tomato plants but vanishes under "When do tulips bloom?" The product owner files it as a bug. The most likely cause is adaptive thinking on the Claude API: Claude skips thinking on requests that it can answer directly, and such a response has no thinking block, the content block that would hold the reasoning. If some of the skipped questions did need more reasoning, the developer can raise the effort setting for those requests. That is not a way to force the link to appear, since no effort level guarantees a thinking block. The app should hide the link when a response has none and treat that as a normal result.